An online grocer's developer stores each shopper's cart in a map and looks it up by the identifier that arrives in a request header. He needs a plan for the day that header stops arriving.

His service is an HTTP Model Context Protocol (MCP) server using `Mcp-Session-Id`. Under SEP-2567 (created 2026-03-11, Final status), which removes MCP sessions, such servers must migrate to explicit state handles: identifiers that the server mints and the model threads through later calls. The migration is mechanical and has three steps:

1. Replace the session-scoped state map with a handle-keyed state map.
2. Add a `create_*` tool.
3. Add the handle as a parameter to the stateful tools.

For the cart, the tools take this shape:

```
create_basket()            // returns a basket_id
add_item(basket_id, ...)
```

On the wire, `basket_id` is an ordinary string with no special schema.